**Is it true that /new-leads in Windsor.ai for CRM also flags leads nobody has followed up on?**

True. The /new-leads command in the Windsor.ai for CRM plugin for Claude includes the leads that have no follow-up yet. Its main output is the new leads and contacts of the last 7 days, each shown with source, owner and stage. A sales manager who runs it therefore sees where the recent leads came from, who owns them, what stage they are in and which ones are still waiting for a follow-up.